Kofi, a platform engineer, wants his team's agents to fetch tool definitions only when needed. One old service keeps receiving all of them at the start, even after he forced the setting on.

The feature is tool search in the Claude Agent SDK. It is on by default and is controlled by the `ENABLE_TOOL_SEARCH` environment variable. Leaving the variable unset and setting it to `true` both turn tool search on, with identical fallbacks. The SDK loads definitions upfront on:

- models earlier than Opus 4 and Sonnet 4
- Google Cloud Agent Platform models earlier than Claude Opus 4.5, Sonnet 4.5 and Haiku 4.5
- Microsoft Foundry deployments hosted on Azure

For a model on the SDK's unsupported-model list, no `ENABLE_TOOL_SEARCH` value overrides upfront loading. Kofi's old service runs a model earlier than Sonnet 4, so setting `true` had no effect there, and the fix is a supported model.